A team lead at a small agency notices that his developers each phrase requests to Claude Code differently, and the newer ones often stare at an empty prompt unsure what to type. He considers writing a separate cheat sheet for every place the team uses Claude Code. That isn't needed. Claude Code's prompt recipes are prompt patterns for everyday tasks: exploring unfamiliar code, debugging, refactoring, writing tests and creating PRs. Each recipe works in any Claude Code surface, so a single shared list serves everyone. The recipes are meant to be adapted to the project. A pattern such as "find the files that handle user authentication" becomes "find the files that handle invoice exports" on a client's accounting app, with the feature name swapped for the one that matters.